**I removed my session's budget. Can I put it back?**

*I'm new to Claude Managed Agents. While testing in Python I cleared the spend limit on a session with `budget=None`, and now I'd like the limit back. What do I send to restore it?*

There is nothing you can send, because removing a session budget is permanent. A budget, the enforced cap on a session's list cost, can only be attached when the session is created with `sessions.create`. Once a session has no budget, it cannot gain one through `sessions.update`.

If you need capped work again, create a new session and set its budget at creation. Next time a session needs more headroom, update `max_list_cost` to a higher amount, which keeps the budget attached and adjustable. Budgets run under the `managed-agents-2026-04-01` beta header and need `anthropic>=0.121.0` in Python.